Rotating a Compliance Access Key or a Console Admin API key, the two key types that call the Claude Compliance API, can be done without an outage. The order is fixed:

1. Create a new key that has the same scopes as the current one.
2. Update the integration so that it sends the new key.
3. Verify that the integration succeeds with it.
4. Delete the old key.

Stored pagination cursors need no reset, since a cursor is scoped to the organization and survives the change of key.